Before a sell-side Confidential Information Memorandum can be drafted, the raw material has to be collected: 3-5 years of historical financials, a budget or forecast, management presentations, earlier presentations or board decks, an org chart, the company's website and marketing materials, customer data that is anonymized if needed, and a quality of earnings report where one is available. Asking for these available inputs is what Claude is instructed to do in Step 1 of cim-builder, a skill in the Investment Banking plugin of anthropics/financial-services.